**Support reply: "My setup call failed, so why are there events?"**

> I called the Claude Tag API to set up a Slack channel and got a channel setup error. The Activity Feed still shows two events with an ID like `cagt_…` that I have never seen. Earlier, a refused request logged nothing. Which behavior is right?

Both are expected in the Claude Tag API beta, which is available to Claude Enterprise organizations only.

Your earlier request was refused before anything was stored, and such requests record no event. `GET` requests are also silent, as are requests that change nothing, unless they send a secret. A channel setup error is different: the request had already set the channel up, so it recorded both setup events, `ccr_agent_created` and `ccr_agent_slack_binding_created`.

The `cagt_` value is the agent ID, which events use to identify a channel or workspace. You have not seen it because no response of the Claude Tag API holds it. Open the `ccr_agent_slack_binding_created` event and you will find it in `agent_id`, next to Slack's own IDs in `slack_team_id` and `slack_channel_id`. The channel field is empty when the agent is a workspace. For other channels, this match works only if the feed recorded their binding event.

Here is what to expect next. Attaching a Claude Tag Bundle with the API records one event only, `ccr_agent_proxy_profile_bound`, and detaching it records `ccr_agent_proxy_profile_unbound`. Look for your `cagt_` ID in `scope_id` on those two, not in `agent_id`. If you remove the channel instead, you will see `ccr_agent_deleted` but no event per Bundle. Read that event as detaching all of the channel's Bundles.